**Q: I exported `ANTHROPIC_FOUNDRY_RESOURCE`, but `ant` doesn't seem to be using Microsoft Foundry for my Claude calls. What am I missing?**

That variable alone doesn't select Foundry. The Anthropic CLI (`ant`) picks Microsoft Foundry when it finds one of three things: the `ANTHROPIC_FOUNDRY_API_KEY` variable, the `ANTHROPIC_FOUNDRY_AUTH_TOKEN` variable, or the `--foundry-resource` flag. You also need `ant` 2.6.0 or later. If it still isn't chosen, look at what comes earlier, because credentials resolve first-match-wins. `ANTHROPIC_API_KEY`, `ANTHROPIC_AUTH_TOKEN`, a named profile, Workload Identity Federation variables, Claude Models on Google Cloud (Anthropic managed) settings and Claude Platform on AWS settings are all checked before Foundry.